**Copied the key from my first-party Claude API project into a new app that targets Claude Platform on AWS, and it isn't accepted. Is the key broken?**

The key is the wrong kind for that endpoint. Keys created in the standard Claude Console at platform.claude.com are for first-party API access, and they don't work with Claude Platform on AWS. Keys for this platform are managed in the AWS Console:

1. Go to **Claude Platform on AWS → API keys**.
2. Click **Generate a key**.
3. Copy the key value.

Supply the new key by setting the `ANTHROPIC_AWS_API_KEY` environment variable, or pass it as an option when you create the SDK client (`api_key` in Python).

```bash
export ANTHROPIC_AWS_API_KEY='your-key-value'
```